**Q: I'm new to writing hooks. Could you walk me through the plugin-dev example that only scans files when a flag is set?**

The example for the Temporarily Active Hooks pattern in the plugin-dev hook-development reference, a guide to Claude Code hooks, is a short bash script:

```bash
#!/bin/bash
# Hook only active when flag file exists
FLAG_FILE="$CLAUDE_PROJECT_DIR/.enable-security-scan"

if [ ! -f "$FLAG_FILE" ]; then
  # Quick exit when disabled
  exit 0
fi

# Flag present, run validation
input=$(cat)
file_path=$(echo "$input" | jq -r '.tool_input.file_path')

# Run security scan
security-scanner "$file_path"
```

`FLAG_FILE` names the flag file, `.enable-security-scan`, in the project directory. Without that file the script exits at once. With it, `input=$(cat)` captures the hook input, `jq -r '.tool_input.file_path'` pulls out the path, and the example command `security-scanner "$file_path"` runs on that path. The reference says Claude Code needs a restart after the flag file is created or removed.